A restart should happen only when the stored server certificate matches the stored certificate authority (CA). On a Helm-deployed Claude Enterprise MCP tunnel whose setup-created CA you are replacing, `&&` enforces this by chaining the rollout behind `openssl verify`:

```bash
kubectl -n mcp-tunnel get secret mcp-tunnel -o jsonpath='{.data.ca\.crt}' | base64 -d > ca.crt
kubectl -n mcp-tunnel get secret mcp-tunnel -o jsonpath='{.data.tls\.crt}' | base64 -d |
  openssl verify -no-CApath -no-CAstore -CAfile ca.crt &&
  kubectl -n mcp-tunnel rollout restart deployment/mcp-tunnel &&
  kubectl -n mcp-tunnel rollout status deployment/mcp-tunnel
```

An existing `ca.crt` in the working directory gets replaced by the extraction. Without `OK` in the output, stop and leave everything unrevoked. The commands assume the install name `mcp-tunnel`. This step is titled **Serve the new certificate**.